# How to manage one RBAC Group's Claude Code managed settings

These steps use the beta Claude Code Managed Settings API on the Claude platform. In each path, `{rbac_group_id}` stands for the identifier of the RBAC Group.

**1. See which groups already have settings.** This call lists the RBAC Groups that have Claude Code managed settings, starting with the group of highest precedence.

```http
GET /v1/organizations/claude_code/managed_settings/rbac_groups
```

**2. Read the group's current settings.** Add the group's identifier to the path.

```http
GET /v1/organizations/claude_code/managed_settings/rbac_groups/{rbac_group_id}
```

An HTTP 404 error with the code `rbac_group_managed_settings_not_found` means that this RBAC Group has no Claude Code managed settings.

**3. Write the settings.** One `POST` call handles both cases: it creates the group's settings, or it replaces the ones that exist.

```http
POST /v1/organizations/claude_code/managed_settings/rbac_groups/{rbac_group_id}
```

**4. Make room if the order is full.** The RBAC Group order can hold only a limited number of groups. When it already has the most groups allowed, the API reports `rbac_group_order_limit_exceeded` with HTTP status 400. The fix is to delete another group's settings first.

**5. Delete settings that a group no longer needs.** The `DELETE` call has two effects. It deletes the group's Claude Code managed settings, and it removes the group from `rbac_group_order`, the organization's RBAC Group order.

```http
DELETE /v1/organizations/claude_code/managed_settings/rbac_groups/{rbac_group_id}
```

Step 5 is also the action that step 4 calls for, applied to a different group than the one being added.